**Lost cache and lost thinking after resuming with a new prompt**

A resumed Claude Agent SDK session can lose its prompt cache for the next request and, where the API enforces preserved thinking, the thinking Claude did in earlier turns. Both happen when system prompt recording is off and the session is resumed with a changed `append` or custom prompt. Production apps avoid these losses by keeping recording on. The setting that disables it, meant for iterating on prompt wording, is `snapshot` set to false on the object form of the system prompt.